When his physical therapist asks how the knee has felt over the past three weeks, Owen, a bus mechanic, can only pull out a few scribbled sticky notes. He cannot tell whether the pain is going down.

In the conversation where Claude created his exercise routine, Owen can ask for an Excel progress tracker as a follow-up. Claude can build a structured log plus a summary sheet:

```
Create an Excel spreadsheet to track this routine. Include columns for date, each exercise with sets/reps, pain level before and after (1-10 scale), notes about how it felt, and any modifications I made. Add a summary sheet that calculates weekly totals and shows progress trends over time.
```

Once he logs his workouts there, patterns are easy to see, and he can share his progress with the physical therapist.